**Recommended rollout for Chat and Cowork unified**

Chat and Cowork unified, the Enterprise setting for the new unified Claude experience (chat and Cowork in one conversation), has a recommended staged rollout. Complete a security review first. Then start in a sandbox organization, if there is one, or with a pilot group set up through a role. Before turning it on, review the network egress, connector, sharing, and Computer access settings. Monitor usage and gather feedback for two to four weeks, then expand in waves.